A sports league is switching its Java match-recap writer to reach Claude through Foundry. The developer's plan is to delete the existing SDK line from the Gradle build and put the Foundry one in its place.

That plan removes a dependency that has to stay. With the Anthropic Java SDK, a cloud platform artifact does not replace `anthropic-java`. It is a second dependency, added alongside the first. The league's build keeps this line:

```groovy
implementation("com.anthropic:anthropic-java:3.24.0")
```

Beside it, the developer adds `anthropic-java-foundry`. The two must be at the same version, so with `anthropic-java` at `3.24.0` the Foundry artifact is also declared at `3.24.0`, and a change to one version number calls for the same change to the other.

The rule is identical for `anthropic-java-vertex`, `anthropic-java-bedrock`, `anthropic-java-aws` and `anthropic-java-google-cloud` (beta).